**True or false: check your knowledge of Message Batches API limits**

The Message Batches API lets a developer submit many Claude Messages requests at once through `/v1/messages/batches` and collect the results later. Judge each statement before reading the answer.

**1. "Once a batch has ended, I must wait for retention to expire before its data goes away."**
False. After processing, a batch can be removed whenever the developer chooses by calling `DELETE /v1/messages/batches/{batch_id}`.

**2. "If I spot a bad prompt while the batch is running, I can delete the batch straight away."**
False. Deleting an in-progress batch takes two steps: cancel it, then delete it. Cancellation might not take immediate effect. A submitted batch also cannot be modified, so the corrected prompts go into a new batch.

**3. "Batch requests qualify for zero data retention (ZDR)."**
False. The batches endpoint is listed as not eligible for ZDR. The reasons are its 29-day retention and the storage that asynchronous processing needs. The option to delete a finished batch early does not alter that status.

**4. "Batch processing is not eligible for HIPAA coverage."**
True. For `/v1/messages/batches`, the HIPAA status is "Not eligible", the same as the ZDR status.

**5. "Managed Agents can use batch processing, because batches support nearly all Messages API features."**
False. The broad feature support covers Messages requests placed in a batch, and it has exceptions: `stream`, `speed`, `fallbacks`, `server_timeout_minutes` and `max_tokens: 0` are unsupported, and async tools are unavailable. For Managed Agents, batch processing is not available.